**My collection script matches `local_*` folders to pick up Claude Desktop session working directories. It has started missing sessions. What pattern should it use?**

Matching only `local_<uuid>/` is out of date for Claude Desktop on third-party (3P). Backup, collection, or endpoint tooling that finds working directories by name should match both forms:

* The first eight characters of the session's UUID, such as `9f8e7d6c/`, which is the name a new session gets.
* `local_<uuid>/`, which a new session gets when the eight-character name is already in use. Directories that an earlier Claude Desktop version created keep this name too.

Limit where the script searches. Parent directories under `local-agent-mode-sessions/` can also have eight-character names, so look for working directories only in the directory that holds the `local_<uuid>.json` files.